**Q: We've always written the logic model, budget, SWOT and evaluation plan as separate files. Why would I have Claude put them in one workbook?**

Consistency is the reason. Most people produce program planning documents one at a time and then struggle to keep them in agreement. When Claude builds them as one integrated Excel workbook, the pieces line up: the logic model (inputs → activities → outputs → outcomes) aligns with the evaluation plan, the resources match the activities, and the SWOT analysis (strengths, weaknesses, opportunities, threats) drives strategic decisions. The benefit continues after the first version. Because everything sits in a single framework, related sections stay coherent when you update one element.